A business check is something Anthropic's Verification Portal may ask for during an Enterprise Frontier Safeguards (beta) application. When the applicant is a government agency, the order of steps matters: the agency should ask its Anthropic account team, or contact Anthropic support, before it starts the check. Each government agency submits its own separate application for the program.